**`skills.sandbox_path`**

`skills.sandbox_path` is one of two nested attributes in the `skills` list of the `anthropic_beta_bedrock_agent` data source, the other being `s3_mount`. The data source belongs to the Anthropic Terraform provider and reads a Managed Agents agent on Amazon Bedrock. `sandbox_path` holds just one field, `path`, a read-only string containing the absolute path of the skills folder.

```
skills.sandbox_path.path  (String)
```